A developer at an IT services company manages screen content for a Zoom sub account. She wants to see which rooms show a given playlist, then replace an outdated image.

Two classic OAuth scopes (permissions that an app requests) in the Rooms Web category apply, as listed in the classic scopes reference of the Zoom plugin's oauth skill in `anthropics/knowledge-work-plugins`. The first, `room:read:master`, is described as "View sub account's Zoom Rooms information" and is associated with a single API: List Digital Signage library playlist published rooms. That answers her first question.

Changes fall under `room:write:master`, "Manage sub account's Zoom Rooms information". Its four APIs are Update Digital Signage library playlist published rooms, Add a digital signage image or video, Update a Digital Signage image or video file, and Delete a Digital Signage content item. The listing API does not appear among them.